A freelancer took over a news site's PHP fact-checking tool. The editor's wish list was concrete: put a token limit on the work, find out how caching is behaving, let Claude run code, and let it fetch web pages. The freelancer had to pick one version of the Anthropic PHP SDK.

The relevant additions came in this order:

- 0.16.0 (2026-04-16): token budgets and `user_profiles`
- 0.22.0 (2026-05-13): the cache diagnostics beta
- 0.30.0 (2026-06-18): the `code_execution_20260120` tool
- 0.31.0 (2026-06-24): `system.message` streaming events
- 0.32.0 (2026-06-29): the 20260318 web fetch tool

Version 0.32.0 is the earliest release containing all five entries. In that version cache diagnostics was still a beta. It became generally available in 0.52.0 (2026-09-28), with `diagnostics` on `Message` and `MessageCreateParams`.